A nightly job at a media company shuts down MCP tunnels left over from finished projects. Last night the network dropped in the middle of a request, and the on-call developer cannot tell whether the call went through. She is considering a lookup step before every retry to avoid doing damage twice.

The Archive Tunnel endpoint of the Claude Tunnels API makes that guard unnecessary. Retrying `POST /v1/tunnels/{tunnel_id}/archive` against a tunnel that is already archived changes nothing and returns the tunnel. She can send the same request again with the header `anthropic-beta: mcp-tunnels-2026-06-22` and read the tunnel from the response.

The first successful call is still irreversible, so the job has to pick the right IDs. The Tunnels API is in research preview and may change without a deprecation period.